**Reading what was asked, answered and called in a Claude Tag session**

To see the prompt text in a Claude Tag session, how Claude responded, and which tool calls it made along with their results, read the session's transcript. Transcripts are retrieved through an API that also lists the sessions. This option is limited to organizations on the Enterprise plan, and it works once the organization has enabled that interface, the Compliance API.